**Settle every setting before the instance exists**

All configuration decisions for a Claude browser or desktop agent come up front, since options cannot be altered after construction. For a desktop there are three decisions: enabled members (`configs`), approval (`confirm`), and `tools` entry fields (`tool_configs`, TypeScript `toolConfigs`). A browser has six, the extra ones being `url_policy`/`urlPolicy`, `file_policy`/`filePolicy`, and the state report. The shorter list belongs to the computer toolset class and the longer to the browser toolset class, both in beta in the Python and TypeScript SDKs.